**One check for the route-plus-split-metadata case**

Even with a tunnel route and split metadata in place, an internal OAuth authorization server (or one whose source-IP allowlist blocks Anthropic) can still produce failed sign-ins on a Claude Enterprise MCP tunnel. The risk arises when the MCP server's metadata omits the hostname of that route. So confirm the hostname is present. If so, the Owner adds the connector the standard way; if not, edit the document to fix it. The place to look is `authorization_servers` in that MCP server's `/.well-known/oauth-protected-resource`.